Permissions for apps made with Install as app, the beta Claude Desktop feature that installs artifacts, come in five kinds, and an app must ask before using any of them. Notifications shows notifications while other apps are in use. Keyboard shortcuts responds to key combinations while other apps are in use. Float over other windows draws above other windows and reads the mouse cursor's position. The other two are a menu bar item (macOS) or system tray icon (Windows) and Full access to this computer. The user answers "Allow" or "Don't allow." Apps from outside the organization, or whose maker Claude can't tell, show a warning.